An operations analyst named Tomás wants every open task in his company's Linear workspace copied into a spreadsheet, but his first request brings back only one batch.

Every list field in the Linear GraphQL API is a connection, a paged list, according to the linear-api skill's reference in Anthropic's claude-tag-plugins repository. Connections accept `first`/`after` (or `last`/`before`), `orderBy` and `filter`, and return `nodes` plus `pageInfo { hasNextPage endCursor }`. For `issues`, `first` is the page size, with a maximum of 250. `orderBy` is `createdAt` or `updatedAt`, and an `includeArchived` argument is also available.

```graphql
issues(
  first: 250
  after: "cursor"
  orderBy: updatedAt
  includeArchived: false
) { nodes { id title } pageInfo { hasNextPage endCursor } }
```

Tomás passes each response's `pageInfo.endCursor` as the next request's `after` value and repeats while `hasNextPage` says more pages remain.